**`platform_memory_version_redacted` in the Claude Compliance API**

`platform_memory_version_redacted` is the activity type that the Claude Compliance API uses, in its feed at `GET /v1/compliance/activities`, to report that a historical version of an agent memory document was redacted. Redaction applies to one specific version. It scrubs the content stored for that version, yet the version itself is not removed: its existence is preserved in the memory's history.